**Choosing a runtime and platform for a Claude for commerce agent**

Claude for commerce is Anthropic's open-source blueprint for two agents: a shopping agent that customers use inside your app, and a merchant agent for the people who run the store. Each agent has a working implementation on three paths: the Messages API, the Claude Agent SDK, and Claude Managed Agents. The paths do not all reach the same platforms, so check where your model traffic goes before picking one.

| Where your requests go | Messages API path | Agent SDK path | Claude Managed Agents path |
| --- | --- | --- | --- |
| Claude API | Yes | Yes | Yes |
| Amazon Bedrock | Yes | Yes | No |
| Claude Models on Google Cloud (Google managed) | Yes | Yes | No |
| Microsoft Foundry | Yes | Yes | No |
| Your own gateway | Yes | Yes | No |

A team that calls Claude through the Claude API can choose any of the three. A team that uses Amazon Bedrock, Google Cloud, Microsoft Foundry, or an in-house gateway chooses between the Messages API and Agent SDK runtimes, because the blueprint's Managed Agents path runs on the Claude API. The repository's deployment guide shows where each path selects its platform and which model ID format each expects.

A second decision is how to build. The blueprint ships with a Claude Code plugin that treats your clone of github.com/anthropics/commerce-agents as its reference and builds an agent against your own systems. Its `/scaffold-commerce-agent` command begins with an interview about your stack, plays the plan back to you, and then scaffolds a shopping agent, a merchant agent, or both on the reference packages.